A property manager has sent out a dozen lease agreements through PandaDoc, several of them needing signatures from a tenant, a guarantor and an owner. One morning she cannot tell which person is holding up which lease.

The PandaDoc plugin in the Claude marketplace includes a skill for this, `pandadoc-engagement-tracker`. It follows signing progress per recipient, across the documents that are out. It shows who has signed, who has not, in what order, and which documents have stalled. Because it works at the level of each recipient, the manager can see that a particular lease is waiting on the guarantor, for example.

The skill can also remind signers or fix them. It does that on request, so the manager asks for a reminder or a correction when she wants one.